**"Restrict organization creation" in Claude's Identity and access settings**

"Restrict organization creation" is an option in a Claude organization's Identity and access settings. Enabling it prevents future cases of people inadvertently creating free personal Claude accounts when their OneLogin single sign-on email doesn't match the email that SCIM provisioned. For free accounts that were created before the fix, the admin contacts Anthropic Support to have them removed. The mismatch behind these accounts occurs in Enterprise plans and Console organizations using SCIM provisioning.